Between the `high` and `max` effort levels, Claude Opus 4.7 gained an intermediate setting on April 16, 2026. It suits a coding or agentic job that runs for more than 30 minutes with millions of tokens budgeted, which is the workload it was tuned for. No beta header was needed to select it. The name of this effort level is `xhigh`.